**404 on a flagged message that used a user profile**

*Claude Platform, Safety Cases API. The case lists the message and my access token works for the others, but this one gives me a 404. We sent it with a user profile. Bug?*

That's the expected result. On Claude Platform, an access token can't read a flagged message that you sent with a user profile, and the beta Safety Cases API answers that read with a 404 error. The content has another route: Anthropic writes the message's Transcript file to the workspace's Case bucket, provided the workspace has one. Check that bucket for the file. The credential matters here too, because in some organizations certain Enterprise Admin API keys can read this kind of message.